An associate at a small firm had been burned by research memos whose citations she could not trace. She wanted to ask legal questions in Claude, but only if she could check every authority behind an answer. A colleague pointed her to Paxton Legal Research, a listing from Paxton in the Claude marketplace. Its purpose, in the listing's words, is to "Research U.S. law in Claude—with citations you can open and verify." The listing frames the job as turning a legal research question into authorities a person can inspect. She added it to Claude from the marketplace page, asked her question, and opened the cited sources herself before relying on anything. Paxton says legal research still requires professional review, so her own reading of those citations remained part of the work.